An estimator need not wait for a customer's replies to get a view on whether to bid. Claude can recommend bid or no-bid right away on a provisional basis, pointing to the open question whose answer would change the recommendation, while leaving any no-bid as advice and never a decision. Later answers go back in at extraction, not scoring, after which Claude re-scores and reports what moved. These rules belong to customer-inquiry-intake, a skill in the Claude for Manufacturing plugin.